To check whether a retrieval augmented generation (RAG) system gives right final answers, a second model can read each answer beside a reference and return reasoning plus a true-or-false verdict. A rejection in that format looks like this:

```xml
<content>
<explanation>The Generated Answer is incorrect. ...</explanation>
<is_correct>false</is_correct>
</content>
```

The reasoning goes in `<explanation>`, the verdict in `<is_correct>`, and both sit inside `<content>`. This is the end-to-end evaluation from Anthropic's Claude Cookbook RAG guide of July 2, 2024, which calls the two texts the Generated Answer and the Correct Answer. Its recorded results had Claude 3.5 Sonnet as judge of answers written by Claude 3 Haiku.